A technical writer, Tomasz Ferrari, is studying how the Zoom plugin in the anthropics/knowledge-work-plugins repository lays out its skill folders. He finds a troubleshooting checklist in the Cobrowse skill's folder and wonders whether every skill must ship one.

It does not have to. The Cobrowse 5-Minute Preflight Runbook (`RUNBOOK.md`, in the plugin's `cobrowse-sdk` skill) says of itself that it is "an operational convention (recommended), not a required skill file." The standard entrypoint for an agent skill, the runbook notes, is `SKILL.md`. That file has a second job as well: for larger skill docs, `SKILL.md` is also a navigation convention.

So Tomasz can treat `SKILL.md` as the standard place where a skill begins, and a preflight runbook like the Cobrowse one as a recommended addition that sits outside the required files.